The Docker image for the re:Invent 2025 long-horizon coding agent demo includes a global npm install of `@anthropic-ai/claude-code`, the Claude Code CLI. It is there because another dependency requires it: the package that drives the agent loop, invokes tools and holds the hook registrations. In the riv2025-long-horizon-coding-agent-demo repository, that package is `claude-agent-sdk`, at version 0.1.6 or later.